**Data center move coming up. Once the Claude allowlist API answers from the new subnet, we're clear to cut over, right?**

That test misleads you. The IP allowlist endpoints of the Admin API (beta) follow a change within seconds, while changes can take up to 15 minutes to reach your traffic, and some Claude Enterprise connections take longer. A successful call to those endpoints proves nothing about your apps.

Keep both ranges listed until the move is finished:

1. Add the new subnet's range and leave the old one in place.
2. Wait about 15 minutes, then confirm that the apps and traffic you're moving work from the new range.
3. Move the traffic.
4. Remove the old range, sending that request from an address that stays on the list.